`/ai-inventory` is a skill in the ai-governance-legal plugin of Anthropic's claude-for-legal GitHub repository. It maintains an EU AI Act inventory one AI system at a time. For each system it tracks a role (provider, deployer, importer, distributor, authorized representative or product manufacturer) and a risk tier (prohibited, high-risk, limited, minimal, GPAI or GPAI+systemic, where GPAI means general-purpose AI). Its description lists these trigger phrases: "ai inventory", "add an ai system", "what systems do we have", "classify this ai system", "eu ai act register" and "ai system registry".